**`egressProxyUrl`**

`egressProxyUrl` is a managed configuration key for Claude Desktop on 3P, supported in version 1.44121.1 or later. Its value is an `http://` or `https://` proxy URL, for example `http://proxy.example.com:8080`. The app sends its traffic through that proxy. The agent, meaning the Claude Code engine behind each session, receives the address as `HTTPS_PROXY` and `HTTP_PROXY` in every session on the device. On macOS and Windows, commands in the sandboxed shell (the isolated environment for task commands) get the same variables. Loopback and `.local` hosts still connect directly.